# Worked example: what schema the Claude PHP SDK infers from a class

For structured outputs, where Claude's reply conforms to a JSON schema, the Claude PHP SDK reads native PHP 8 property types from a class implementing `StructuredOutputModel`. Consider this order model:

```php
use Anthropic\Lib\Attributes\Constrained;
use Anthropic\Lib\Concerns\StructuredOutputModelTrait;
use Anthropic\Lib\Contracts\StructuredOutputModel;

class Item implements StructuredOutputModel { use StructuredOutputModelTrait; public string $sku; }

class Order implements StructuredOutputModel
{
    use StructuredOutputModelTrait;

    public string $id;
    public int $quantity;
    public float $total;
    public bool $paid;
    public ?string $note;
    public Item $featured;

    #[Constrained(itemClass: Item::class)]
    public array $items;

    /** @var string[] */
    public array $tags;
}
```

| Property | Schema result | Required? |
| --- | --- | --- |
| `$id` | `"string"` | Yes |
| `$quantity` | `"integer"` | Yes |
| `$total` | `"number"` | Yes |
| `$paid` | `"boolean"` | Yes |
| `$note` | Optional field | No |
| `$featured` | Nested object | Yes |
| `$items` | `"array"` with an `items` schema | Yes |
| `$tags` | `{"type":"array"}` | Yes |

Only `$note` is optional, because its type is nullable (`?string`). Every property whose type is non-nullable becomes required.

The two arrays differ in how much the schema says about their elements. `$items` gets an `items` schema because its element type is itself a `StructuredOutputModel`, named through `itemClass`. A `/** @var Item[] */` docblock would be the other way to declare it. `$tags` holds scalars, so its docblock adds nothing and the array is unconstrained. An `int[]` array is treated the same way.